On-call engineers at a web-hosting provider get incident digests from a Go worker that sends alert text to Claude. When a digest goes missing, nobody can tell whether the worker ever made the request. The worker has no tracing dependencies, and the author wants to start by printing request records to standard output.

OpenTelemetry tracing in the Anthropic Go SDK addresses this by emitting a span for each request that the SDK sends. After getting the latest Anthropic SDK, a Go application that doesn't use the OpenTelemetry SDK yet fetches two packages: the OpenTelemetry SDK and its stdout trace exporter.

```bash
go get github.com/anthropics/anthropic-sdk-go/v2@latest
go get go.opentelemetry.io/otel/sdk go.opentelemetry.io/otel/exporters/stdout/stdouttrace
```

The `stdouttrace` package is the console exporter that prints spans. Once they appear, the author can replace it with an OTLP exporter that points to the team's observability platform.